A city transit agency wants software that studies ridership files, compares several proposed bus networks, checks its own figures, and hands the board a finished slide deck. The developer expects each run to take most of an afternoon and needs to pick a Claude model.

Claude Fable 5.2 (`claude-fable-5-2` on the Claude API) is built for this kind of job: demanding reasoning and long-horizon agentic work, meaning tasks that an agent pursues over many steps. Its typical uses are agent sessions that run for hours, multistep deep research, and analysis carried through to a completed document, spreadsheet, or deck.

The trade-off is price. Claude Fable 5.2 charges $8 per million input tokens and $40 per million output tokens, double the $4 and $20 of Claude Opus 5.6. The agency should budget each network study at the higher rates.